**Shortcut for DevTools in Claude Desktop, and why two windows?**

*I set `allowDevTools` to true in `developer_settings.json` to debug my Model Context Protocol (MCP) integration in Claude Desktop. Which keys open Chrome DevTools? A friend said two windows popped up for him. Did he break something?*

Press `Command-Option-I` on macOS or `Ctrl+Alt+I` on Windows. The shortcut is the second step, after creating `developer_settings.json` with this content:

```json
{"allowDevTools": true}
```

Your friend didn't break anything. Two DevTools windows are expected in Claude Desktop: one belongs to the main content window, and the other belongs to the app title bar window. Seeing both means DevTools opened normally.